At a logistics company, an engineer maintains a tool that pulls shipment details out of freight emails with the Claude API. To trim spend, he is tempted to lower the effort setting in an unannounced config change and watch for complaints.

Effort is a tradeoff lever, along with budgets, model choice and multi-model architectures. These levers save money by exchanging accuracy for cost, which separates them from free wins such as prompt caching and batch processing, where output quality is unchanged.

The published tradeoff curves give only a range of savings, and the quality cost stays unknown until the project's eval runs. So he runs the eval with the lower effort, puts the measured quality loss beside the savings, and brings both numbers to the tool's owner. The change ships only on explicit acceptance. Accuracy is never traded for cost silently.